Chloe's company has a dozen repositories, each with its own check script at `scripts/check.sh`. She wants one shared Claude Code plugin whose hook runs the script belonging to whichever project is open, without bundling a copy or hard-coding anyone's folder.

The plugin variable `${CLAUDE_PROJECT_DIR}` fits. It resolves to the project root and is intended for project-local scripts and config files, in contrast to `${CLAUDE_PLUGIN_ROOT}`, which points at files shipped inside the plugin. Her hook uses it in the command, with double quotes so a path containing spaces stays one word:

```json
{
  "hooks": {
    "PostToolUse": [
      {
        "hooks": [
          {
            "type": "command",
            "command": "\"${CLAUDE_PROJECT_DIR}\"/scripts/check.sh"
          }
        ]
      }
    ]
  }
}
```

Hook processes also receive `CLAUDE_PROJECT_DIR` in their environment.